Before he emails the whole staff of a piano tuning network to reconnect, Kenji wants evidence that his sign-in fix worked. Asking a colleague whether it "looks connected" feels too thin.

He changed a Claude Enterprise MCP tunnel so that the OAuth token exchange passes through it. He added a route for the authorization server, and an Owner put that route's tunnel hostname in **Token endpoint** of the Tunnel OAuth configuration.

The evidence is in the log of the proxy, a component of the tunnel stack. While someone signs in, Kenji checks it for two things: the token request arrives, and the authorization server answers it. Seeing both confirms that the exchange goes through the tunnel. Members still have to connect again. On a research preview tunnel, this check applies only on release 3.0.0 or later.